Kenji's company runs Claude Code through Amazon Bedrock. A friend at another firm shows him Claude looking things up online in the middle of a task, but in Kenji's sessions Claude has no way to run a search.

The difference is the provider. Claude Code's built-in WebSearch tool isn't available on Amazon Bedrock. It is available on the Claude API, Claude Platform on AWS, Claude Models on Google Cloud (Anthropic managed), and Microsoft Foundry. On Google Cloud's Agent Platform it works with Opus 4, Sonnet 4, Haiku 4.5, and later models. Claude Platform on AWS and Amazon Bedrock are listed separately, so the AWS name alone doesn't settle the question. Kenji can move to one of the supported providers, or add an MCP server that exposes a search tool from a different search provider.